A backend developer at a logistics company started a background job that reorganizes his agent's memory store. Now he wants to know where it stands, where the result went and how many tokens it consumed.

In the Claude API, that job is a dream: an asynchronous job that reads a memory store and past sessions and writes a reorganized version of the store. The endpoint that answers his three questions is Get a Dream:

```
GET /v1/dreams/{dream_id}
```

He puts the dream's ID in the path and receives a `BetaDream` object. The `status` field shows the job's state, `outputs` names the output memory store, and `usage` reports tokens. Since the job is asynchronous, he can poll by calling the endpoint again later. The Dreams API is in research preview, so request and response shapes may change without the deprecation period that stable endpoints get.